**Why today's numbers are missing and last week's moved**

Deepak runs a nightly script that stores per-employee Claude activity in his company's warehouse. It fails whenever he asks for the current day, and a figure he saved on Tuesday looks slightly different when he fetches it again on Friday.

Both symptoms are expected behavior of the Claude API's List User Activity endpoint (`GET /v1/organizations/analytics/users`, for Claude Enterprise organizations with a `read:analytics` key). Data is typically available with a 1-day lag, and the lag varies by query. When a date is too recent, the error names the latest available day, so Deepak can retry with that date. Figures may also be revised by a few percent over the following days, which is why refetching recent days keeps his stored copy current.